**Reference: expiration and refund terms for Claude usage credits**

Usage credits are purchased by Pro, Max, and Ultra subscribers to continue using Claude beyond their plan's included limits.

| Situation | Outcome |
|---|---|
| Bought before December 7, 2026 | The credits do not expire. |
| Bought on or after December 7, 2026 | The credits generally expire 12 months after the purchase date. |
| Subscription canceled | No refund is issued, and the balance stays on the account. |
| No active paid plan | The credits cannot be used. |
| Fraud, or local law requires a refund | The purchase is excepted from the no-refund rule. |
| In-place upgrade to Team | Credits bought directly from Anthropic are refunded. |
| Personal account moved to an organization | Credits bought directly from Anthropic are refunded. |
| Account closed with **Start fresh** | Credits bought directly from Anthropic are refunded. |
| Account closed at a domain claim deadline | Credits bought directly from Anthropic are refunded. |

**Notes on expiration.** The 12-month period is the general rule, and dates differ in certain jurisdictions. It covers one-time purchases, usage bundles, and auto-reload purchases (automatic top-ups). Unused credits leave the balance when they expire. Each subscriber can find their dates on the Usage page in Settings, and Anthropic sends an email ahead of expiration.

**Notes on refunds.** Outside the exceptions in the table, usage credit purchases are non-refundable. Credits that were already spent are never returned.